`/campaign-report` is one of four slash commands in Windsor.ai for Search Ads, a Claude marketplace plugin made by Windsor.ai. It produces a campaign performance report. The report runs across every connected account on the plugin's three platforms, which are Google Ads, Microsoft Ads (Bing Ads) and Yahoo! JAPAN Ads.